Farid administers laptops for a leadership offsite that includes an agent-building session. Expecting the usual scramble, he drafted a ticket requesting CRM and monitoring credentials for forty attendees.

He can drop the ticket. The session uses anthropics/agent-sdk-workshop, the hands-on materials for the Python Claude Agent SDK, and that repo requires no external API keys beyond `ANTHROPIC_API_KEY`. Every tool is backed by static JSON in the repo, so there are no third-party keys and no network dependencies other than the Claude API itself.

After cloning and running `pip install`, each attendee copies the example environment file, pastes the key into `.env`, and runs the demo:

```bash
cp .env.example .env
./workshop check
./workshop demo
```

The `./workshop check` script catches setup problems before the timed exercises begin, including a wrong Python version, a missing key, or a key pasted into `.env.example` instead of `.env`.